How does a Go handler tell a piece of text from a piece of JSON, or notice that Claude's message has ended? It uses two type switches on events from the Go SDK's streaming tool runner, a beta feature. The outer switch, on `event.AsAny()`, separates content block deltas from the message stop event, `anthropic.BetaRawMessageStopEvent`. The inner switch, on the delta's `AsAny()`, yields `anthropic.BetaInputJSONDelta` with `PartialJSON` or `anthropic.BetaTextDelta` with `Text`.

```go
for event, err := range events {
	if err != nil {
		log.Fatal(err)
	}
	switch e := event.AsAny().(type) {
	case anthropic.BetaRawMessageStopEvent:
		fmt.Println()
	case anthropic.BetaRawContentBlockDeltaEvent:
		switch d := e.Delta.AsAny().(type) {
		case anthropic.BetaInputJSONDelta:
			fmt.Print(d.PartialJSON)
		case anthropic.BetaTextDelta:
			fmt.Print(d.Text)
		}
	}
}
```